**A large browser window produces a capture the model can't accept**

Running the automated browser in a very large viewport can yield pictures bigger than the chosen model's image size limits. Nothing on Anthropic's side scales them down for the browser use tool, so such a picture gets the whole Messages API request rejected as an `invalid_request_error`. Put a resize step between capturing the page and building the `tool_result`. With `browser_toolset_20260801`, that step belongs to the application that operates the browser.